To have Claude Cowork compare a vendor agreement, an NDA or a SaaS subscription with a team's playbook, point out the deviations and draft the redlines, a user has two routes. A written prompt requesting a contract review works with no plugin at all, which matters in organizations where an admin controls plugins and hasn't made this one available yet. The ready-made route is the Commercial Legal plugin's `/review` skill, already structured for that job.